**Briefing: the PagerDuty connector for Claude**

The Claude marketplace carries a listing for a connector named PagerDuty. Its one-line description reads "Official PagerDuty-hosted MCP: Manage incidents, services and on-call schedules." MCP stands for Model Context Protocol. According to that description, the connector is official and PagerDuty hosts it. The listing includes an "Add to Claude" link for adding it.

The connector works with the user's own PagerDuty account, and the listing names four activities that it supports:

1. Managing incidents
2. Creating services
3. Scheduling overrides
4. Tracking on-call rotations

Its functions appear on the listing as named tools. Most of them come in pairs, with one name starting with `browse_` and the other starting with `manage_`. Seven areas have such a pair. The three subjects in the headline description are among them: incidents have `browse_incidents` and `manage_incidents`, services have `browse_services` and `manage_services`, and schedules have `browse_schedules` and `manage_schedules`.

Another four paired areas go beyond the headline. Teams are covered by `browse_teams` and `manage_teams`. Event orchestrations are covered by `browse_event_orchestrations` and `manage_event_orchestrations`. For alert grouping the names are `browse_alert_grouping` and `manage_alert_grouping`, and for status pages they are `browse_status_pages` and `manage_status_pages`. Together the seven pairs make up fourteen tools.